Before each request, a freelance web developer stops to decide how hard her coding tool should work, and the constant fiddling has started to wear on her.

Anthropic's guidance for Claude Code, set out in Lydia Hallie's July 7, 2026 article, is to use the model's default effort level for most tasks. Effort level governs how much work Claude does on a request. The default is the level where Claude scales its use of tokens, the pieces of text it generates, to what most people would want to spend on a task.

Hallie describes effort as a manual override for how hard and long Claude works. It should be chosen deliberately when someone strongly prefers thoroughness or speed because of their domain or type of work. It is meant as a general preference rather than a task-by-task decision, so the developer can set it once or leave it at the default.